**Hosting a Claude Agent SDK agent for multi-tenant production**

Serving many tenants, or working in a regulated environment, calls for more machinery around a Claude Agent SDK container. Each conversation gets its own pod, a gateway authenticates callers and scopes sessions to their tenant, outbound network access is locked down, and pre-warmed pods wait in a standby pool. The price is operational, since the cluster, Redis and the gateway are all yours to run. Teams with an existing cluster may also want this so that agents are operated like their other workloads. The Claude Cookbook's Python hosting notebook names it tier 3, Kubernetes, above Docker and Modal.